Someone adding a cargo feature to the `anthropic` Rust crate also adds a row for it in `src/lib.md`. Someone adding an example has two duties: start the file with a single `//!` sentence plus the command that runs it, and give it an entry in `Cargo.toml`. The number of examples stays low, roughly one short example per helper. Both conventions are written in the CLAUDE.md of anthropics/anthropic-sdk-rust.